An instructional coach notices that a new teacher prints AI-drafted practice sets after a glance at the formatting. When a set disappoints, the teacher submits the same request again and hopes for a better result.

The coach can point to Discernment, a skill from Claude Academy's "AI Fluency for K-12 Educators" course. It is the second half of the Description-Discernment loop, in which a person describes what they want and then evaluates the model's response. Discernment means judging what came back for its quality, its relevance and its bias, and then feeding that judgment forward so the next prompt is sharper.

Both parts matter for this teacher. Reading a practice set closely might reveal that the problems drift from the week's topic, which is a relevance problem. That finding then goes into the next prompt as a stated requirement.